**Q: I use Claude on my phone, in the browser, and through Claude Code. Does the monthly recap only count chats from the device I open it on?**

No, your chats on all your devices are included. Claude builds the monthly recap from your recent chats, your Claude Code sessions, and Cowork tasks in the cloud. A line on the recap page says which of these were used, for example: "Based on your Claude chats, cloud Claude Code sessions, and cloud Cowork tasks, not sessions or tasks that run only on your computer." The recap is designed to leave out those local-only Claude Code sessions and Cowork tasks, along with certain conversations such as incognito chats. It is available on Free, Pro, Max, and Ultra plans when memory is on.